Late in a sprint, a freelance programmer working for an online plant shop still has one ticket open. The shop's remote tool returns leaf photos, but Claude gets just a line of text saying that an image was returned. She needs to know which setting changes that.

Her requests go through the MCP connector, which connects the Messages API directly to remote Model Context Protocol (MCP) servers. According to Anthropic's Claude changelog of December 18, 2026, passing tool images to Claude is in beta and is turned on with this beta header value:

```
mcp-client-2026-11-21
```

It must be the only MCP beta header she sends, so any other MCP beta header in her requests has to come out. Once it is in place, the connector passes the actual leaf photo from the tool's result to Claude.